To attach two labels to each Claude request, a data engineer used a trick: she set `X-Team` on the client and `x-team` on the individual call, and her gateway received both lines. After she upgraded the Anthropic Python SDK from `0.x` to version 1, only one label arrives.

HTTP header names are case-insensitive, and version 1 treats them that way everywhere it merges headers, including `default_headers` and `extra_headers`. An entry replaces a header of the same name whatever its casing, so two casings of one name no longer produce two header lines. Code that relied on the old behaviour should send one comma-joined value instead:

```python
client.messages.create(..., extra_headers={"X-Team": "analytics,billing"})
```

Here `X-Team` is her own custom header. Both labels now travel on a single line, separated by a comma.